Behind a fitness app's head-coach agent are three others, for strength plans, running plans and meal ideas. Today the app's own code decides which one to call, and the developer would like the head coach to choose instead.

Claude Managed Agents (beta) calls such a list a roster: the agents that a lead agent can delegate to, each working in its own thread. It is declared in the lead agent's `multiagent` block, here in Python:

```python
multiagent={
    "type": "multiagent_20261001",
    "subagents": {"type": "enabled", "predefined_agents": [...]},
    "workflows": {"type": "enabled"},
}
```

The roster is optional and holds up to 20 agents, so three fit easily. The lead agent is given delegation tools automatically and decides when to use them, which removes the routing code. With workflows on, add a `system` prompt line on when to start a run and set a session budget. Amazon Bedrock accepts only the `coordinator` type.